**Following one request through `shopping_agent_sdk`**

This trace follows a single console request through the Claude Agent SDK runtime of the shopping agent in Anthropic's `anthropics/commerce-agents` repository.

```bash
python shopping-agent/runtime-agent-sdk/main.py --once "a light tent for two under $250"
```

Without `--once`, the same script opens a chat with the mock store.

**Skills in place.** `ensure_project_skills` links `../skills/*` into `.claude/skills/`, a gitignored folder in the runtime's directory, and the options allow the `Skill` tool for those skill names.

**The CLI starts.** The SDK launches the Claude Code CLI, which runs the loop and caching. The static prompt comes from `shopping_agent.prompt`. It contains the same skill index and also `SKILL_TOOL_ADAPTER`, defined in `commerce_common/agent_sdk.py`, which redirects the model from `load_skill` to `Skill`.

**The message is prepared.** For earlier models the host handles grounding. `run_turn`, the function that sends a message and collects the result, carries out the reads required by the grounding rules and appends what they return to the message. The terms rule is still handled as a prompt rule.

**Tools run.** The `Skill` tool reads `.claude/skills/<flow>/SKILL.md`. Calls named `mcp__storefront__*` travel from the CLI to your process, where `shopping_tools.py` serves them as an in-process MCP server over `ShoppingToolExecutor`. The `StorefrontBackend` is `MockRetail` by default; in production it is your own.

**The turn closes.** Turn close is a hook. On an earlier model, a post-tool-batch hook ends the turn on its chips, whereas on an older CLI the model writes a closing line.

**Output appears.** The console shows the reply, every presentation payload as JSON, the tools called and the cost.